A workload that holds an OIDC JWT from its own identity provider can trade that JWT for a short-lived Anthropic access token. On Claude Platform this trade is part of Workload Identity Federation. The Anthropic SDK can carry it out automatically, taking the values it needs from environment variables. On the wire, the exchange is a JSON request using the RFC 7523 `jwt-bearer` grant, and the endpoint that accepts it is `POST /v1/oauth/token`.